**Q: The API rejected an `x-forwarded-` header on my Anthropic telemetry destination. Surely I can get around that by spelling it with underscores?**

That won't work. For the reserved-name check, `_` in a name counts as `-`, so a name beginning with `x_forwarded_` is treated like one beginning with `x-forwarded-` and is rejected too.

The check applies to `headers_wo`, the write-only map of request headers on the `anthropic_beta_telemetry_destination` resource in the Anthropic Terraform provider. Reserved names are rejected there. Examples include `host`, `cookie` and `user-agent`, along with names that start with `content-`, `proxy-`, `x-forwarded-` or `anthropic-`. These are examples, so other names may be reserved as well. The typical use of the map is a collector's authentication header, such as `authorization`.